Authors of Claude Code slash commands who need the full specification of the YAML metadata at the top of a command file can find it in anthropics/claude-plugins-official on GitHub. Inside that repository, the plugin-dev plugin has a skill called command-development, which gives guidance on creating slash commands. The skill's README lists, among its detailed references, a document described as "Complete YAML frontmatter field specifications". That document is `frontmatter-reference.md`, kept in the skill's `references` folder.